**Hi all, new here. I'm trying to work out which direction data flows in the review folders of an EFS bucket. Who writes what?**

In Enterprise Frontier Safeguards (EFS, beta) customer-owned storage on Amazon S3, Anthropic works in those prefixes through the IAM role ending in `review`:

- `review-cases/`: it writes, reads and lists Safety Cases.
- `review-summaries/`: it writes summaries.
- `review-notices/`: it writes Safety Notices.
- `review-responses/`: it reads and lists your team's responses.

So the role writes into the first three prefixes and only consumes the fourth. Deletion follows the same line. Cases, summaries and Safety Notices can be permanently deleted by the role, while writing, changing or deleting a response is beyond its permissions.